Many requests in one asynchronous batch may share the same prompt content, such as a common grading rubric, and it helps when they find that content already cached. How often they do is the cache hit rate. To raise it, Anthropic shipped a Claude API change on January 10, 2025, that optimized support for prompt caching in the Message Batches API.